Halima maintains the internal admin dashboard at a property management firm. She is adding a detail screen on which staff can view one of the firm's memory containers and save changes to it. Out of habit she has pencilled in PUT for the save button, and she wants to check that against the reference.

In the Claude Memory Stores beta API, a single memory store is addressed by putting its `memory_store_id` in the path. The documented method for an update is POST, so her PUT has to change:

```
GET /v1/memory_stores/{memory_store_id}
POST /v1/memory_stores/{memory_store_id}
```

The GET request retrieves the memory store and can feed the detail screen. The POST request to the identical path updates that store and belongs behind the save button. The ID segment matters here, since `POST /v1/memory_stores` with no ID is the create operation.